Before writing any application code, Owen wants to try things from his terminal. He has an Anthropic API key in an environment variable and wants a production-labelled home for the credentials his agents will use.

Create a Vault in the Claude API's Managed Agents beta works with a single curl command. A vault stores credentials for agents during sessions; this request names it and attaches one metadata pair:

```bash
curl https://api.anthropic.com/v1/vaults \
    -H 'Content-Type: application/json' \
    -H 'anthropic-version: 2026-10-21' \
    -H 'anthropic-beta: managed-agents-2026-04-01' \
    -H "Authorization: Bearer $ANTHROPIC_API_KEY" \
    -d '{
          "display_name": "Example vault",
          "metadata": {
            "environment": "production"
          }
        }'
```

The API key goes in the `Authorization` header as a bearer token. On success Owen gets a 200 response containing the new `BetaManagedAgentsVault`, whose `id` starts with `vlt_`.